Olu does not want to watch a terminal all night in case an agent keeps requesting network access it has been refused. The openshell-policy reference in `anthropics/claude-quickstarts`, for Claude Managed Agents in NVIDIA OpenShell sandboxes, lets the reviewer, the service that decides an agent's proposed rules, stop a session itself through the same path as `agentpolicy stop`.

The `breaker` setting in `agentpolicy.yaml` has two triggers. A session is stopped after `max_rejections` rejected proposals, 3 by default, counted since it was last resumed. It is also stopped at the first decision whose code is in `stop_on`, which by default holds `suspicious`, the Claude reviewer's code.

In production Olu runs with proposals off. Every proposal is then a rejection, so with the default an agent that keeps asking is stopped at the third.